**Why a Claude Tag network event can lack a response status**

Some entries downloaded from the Network events tab of Claude Tag's Activity page can come without a response status. This happens when the entry captures what Anthropic answered to the proxy rather than the sending of the request, which means it can't confirm that the request went out. Entries take this form for requests forwarded by a self-hosted Agent Proxy itself.